**Q: I asked Claude to analyze some discovery documents and the write-up came back more casual than I'd hand to another lawyer. What did I miss?**

The prompt probably didn't say what kind of document you wanted. Without direction on format, Claude's output may default to more casual formatting. Asking for a "professional legal memo with clear sections" cues Claude to use appropriate formality, proper section headings and citation style. A line like this does the job:

```
Generate a professional legal memo with clear sections, proper
citations to source documents, and formatting suitable for sharing
with co-counsel.
```

Whatever the format, verify the cited document numbers, dates and quotes before using the memo's content in filings.